**The `stop_reason` on `session.thread_status_idle`**

`session.thread_status_idle` has two possible meanings in a Claude Managed Agents (beta) multiagent session. The thread (one agent's separate event stream) is awaiting input, or it is paused because the budget shared by the whole session was reached. The event type alone does not distinguish them, so read `stop_reason`: the value `budget_reached` marks the budget pause. That field is shaped like `session.status_idle.stop_reason`. The payload also names the thread in `session_thread_id` and its agent in `agent_name`.